The /draft-response skill of Anthropic's customer-support plugin spells out what its communication principles require of a reply. The customer's situation is acknowledged before any jump to solutions. The reply never overpromises, never misleads and never hides bad news in jargon. Where appropriate it takes responsibility, saying "we" and not "the system" or "the process". Every response carries a clear next step or call to action. A frustrated customer is met with empathy first, and an excited customer is met with enthusiasm.